A research nurse was out sick when her team began an AI-assisted study draft. She wants to check what the tool was told about the product and what background it found before any writing began. In the Clinical Trial Protocol skill, a Claude Code skill in the Claude for Healthcare plugin of anthropics/healthcare, the first two workflow steps each leave a JSON file. Step 0, Initialize, collects intervention information, such as whether it is a device or a drug and its indication, into `intervention_metadata.json`. Step 1, Research, searches ClinicalTrials.gov and finds FDA guidance, then writes `01_clinical_research_summary.json`. She opens the first file to confirm the product type and indication, and the second to read the research summary that precedes the drafting steps.